**A Claude marketplace plugin for building SAPUI5 and OpenUI5 apps**

Developers who work with SAPUI5 or OpenUI5 and want to create apps, validate them, consult the API docs or obtain development guidelines have a matching entry in the Claude marketplace. That entry is a plugin that supplies an MCP server aimed at SAPUI5/OpenUI5 development. Its name is SAPUI5 MCP Server, and its description sums up the purpose this way: "Create and validate apps, access API docs, and get development guidelines."